In Python, `timeout=(c, r)` in `requests` and `httpx.Timeout(n)` act as per-chunk read timeouts. They reset with every byte received, so they do not cap total elapsed time, and a trickling connection to Claude Managed Agents can block indefinitely. Raw-HTTP polling that needs a hard deadline should track `time.monotonic()` at the loop level and exit explicitly once the limit passes. The preferred route is the SDK's `sessions.events.stream()` or `sessions.events.list()` in place of hand-rolled HTTP.